**Q: Checking my understanding of `/math-proof:siege`: after the judge raises the goal, the earlier proved result is still kept as a fallback?**

Yes. When the judge in the math-proof siege skill raises the goal to a more significant statement, it does not retract the proved goal or its `[AUDIT]` lines, the ledger entries recording that verify queries checked the written proof. They stay in force as ordinary entries, and that result is what the final document presents if the raised goal is not reached.

There is one caveat. If a verify query finds a gap in the earlier goal's proof, the judge must retract its PROVED `[GOAL]` line, since a proof that failed its check cannot stay marked that way. The judge then decides afresh which statement is the goal.